**Built-in `gh` and an installed GitHub CLI**

The built-in `gh` is a substitute that Claude Code can provide on self-hosted runners that use Anthropic-managed git. It supports only `gh api`, needs v2.1.287 or later in the runner image, and Anthropic decides per session whether to serve it. An installed GitHub CLI takes its place: when `gh` is on the `PATH` that Claude Code starts with, the session has that `gh` and no built-in one. Operators who want the built-in version should leave the GitHub CLI out of the image. Self-hosted environments are in public beta on Team and Enterprise plans.